**Q: What `max_tokens` for a compaction call on Opus 5.6?**

Use at least 16,000. Claude Opus 5.6 writes long summaries during on-demand compaction, the Claude API beta that condenses a conversation when your application asks. At the `xhigh` or `max` effort level, raise the limit to at least 64,000 and stream the response. The limit covers any thinking as well as the summary, and a call that hits it returns no summary.

This Python SDK call uses the 16,000 minimum, with `history` as your message list:

```python
response = client.beta.messages.create(
    model="claude-opus-5-6",
    max_tokens=16000,
    betas=["compact-2026-09-04"],
    messages=history,
    compaction={"type": "summarize"},
)
```